**Waiting for an echo can hang in two cases**

Client code for Claude Managed Agents might send an event and then wait to see it on the stream before moving on. That usually works, since the stream echoes `user.message`, `user.define_outcome`, `user.tool_result`, `user.custom_tool_result`, `user.tool_confirmation` and `user.interrupt`. The wait never ends in two situations. If the tool call closed before the approval or denial, the `user.tool_confirmation` gets no echo. If the session is paused at its budget, a `user.interrupt` is accepted, ignored and never shown.